**Which scan result counts when two reads disagree**

Troubleshooting steps chosen from an old scan result can become the wrong steps. Say that you noted `errored` for a plugin version and were preparing to follow the error procedure, and then a fresh read from the Plugins API shows a different result. Drop the earlier plan and act on what the newer read shows. The rule covers any change in a version's content scan result.